# Questions and Answers: Coherence at Claude Code Speed

**What was rebuilt in one evening, and by whom?**
A full backend was rewritten in a single evening by the founder behind Elisa, according to the description of that founder's Code with Claude session on claude.com.

**What explanation is given for such a short rewrite?**
The session description credits the structure of the codebase. Its words are "a full backend rewrite in one evening because the boundaries were right", where boundaries are the dividing lines between parts of the code.

**What is Elisa's connection to Claude Code?**
Elisa is a project that won a Claude Code hackathon. Its founder's session covers how to keep Claude Code architecturally coherent when output runs at roughly 10,000 lines a day.

**Where does the founder put CLAUDE.md files?**
They go at every directory level of the project. The session description presents this arrangement as a system prompt for the codebase, borrowing the term for the standing instructions that a model is given.

**How is documentation kept from going out of date?**
The founder maintains a staleness table. Its purpose, as the session page states it, is that docs never rot.

**Which three items does the session description list?**
It lists the per-directory CLAUDE.md files, the staleness table and the one-evening backend rewrite. The first two are practices that the Elisa founder uses for coherence at around 10k lines per day, and the third is an outcome attributed to having the right boundaries.